**Troubleshooting forecast scenario runs in the Claude desktop app**

These entries cover runs in which Claude extends a financial driver model and builds base, upside and downside scenarios.

**Claude isn't using the driver model or the headcount plan.**
Check the working folder. The files Claude needs, such as the driver model, last quarter's assumptions memo and the headcount plan, belong together in one folder on your machine, and Claude must be given access to that folder in the Claude desktop app.

**You can't find the output.**
Claude writes to the folder that it reads from. The extended model, scenario tabs and memo are saved back to the working folder.

**You want the new quarters as formulas beside the existing model.**
Keep the driver model and the prior memo in the working folder or in a connected spreadsheet. With the source files there, Claude writes the new periods and the scenario tabs back as working formulas next to the original.

**A scheduled task didn't reach the folder on your computer.**
During a scheduled task, Claude can access a local folder only if the computer is on and awake and the Claude desktop app is open. Confirm that these conditions hold at the scheduled time.

**The memo doesn't read like your team's memos.**
Put an example that you like into the working folder. Claude matches its structure and voice.

**You don't know where to begin reviewing the draft.**
Add "flag anything you're not confident about" to the prompt. The flagged items tell you where to look first.